Moving from a session's SSE event stream to webhooks in the Claude Managed Agents beta means checking event names, because some of them change between the two channels. Code that watches the stream for `session.status_running` should look for `session.status_run_started` among webhook events. Where the stream says `session.status_idle`, the webhook name gains a final letter and becomes `session.status_idled`.